"Answer in French from now on," set partway through a conversation by a system-role message, is no longer in force once that message has been summarized and the summary sent in its place. The instruction has to be declared again. It goes on the first request that carries the summary, in a `role: "system"` message immediately following that request's new `user` turn, and it stays put on later requests. The lapse occurs at adoption of the `compaction` block in Claude API on-demand compaction (beta `compact-2026-09-04`).